# How to manage beta message batches in the Anthropic Rust SDK

Message batch operations in the beta part of the Anthropic Rust SDK are reached through `client.beta().messages().batches()`. Every method takes one params value, and awaiting the call produces the return type named below.

1. **Create the batch.** Call `create(BatchCreateParams)`, which sends `POST /v1/messages/batches` and returns a `BetaMessageBatch`.
2. **Look it up later.** `retrieve(BatchRetrieveParams)` sends `GET /v1/messages/batches/{message_batch_id}` and also returns a `BetaMessageBatch`. To see many batches, use `list(BatchListParams)`, which sends `GET /v1/messages/batches` and returns `Page<BetaMessageBatch>`.
3. **Read the results.** `results(BatchResultsParams)` sends `GET /v1/messages/batches/{message_batch_id}/results`. Its return type is a stream, `JsonlStream<BetaMessageBatchIndividualResponse>`, rather than a batch object or a page.
4. **Cancel when needed.** `cancel(BatchCancelParams)` uses POST, not DELETE: `POST /v1/messages/batches/{message_batch_id}/cancel`. It returns a `BetaMessageBatch`.
5. **Delete.** `delete(BatchDeleteParams)` sends `DELETE /v1/messages/batches/{message_batch_id}` and returns `BetaDeletedMessageBatch`.

With `results_params` holding a `BatchResultsParams` value, step 3 reads:

```rust
// JsonlStream<BetaMessageBatchIndividualResponse>
client.beta().messages().batches().results(results_params).await
```

The non-beta resource `client.messages().batches()` has these six methods too, on the same paths and with params types of the same names. It returns unprefixed types: `MessageBatch`, `Page<MessageBatch>`, `DeletedMessageBatch` and `JsonlStream<MessageBatchIndividualResponse>`. That pairing also holds for the beta models and messages resources, where, for example, `BetaMessage` stands in the place of `Message`.